**Q: What happens in Tines 3B when something breaks? And what are Autofix and Autotune?**

For failures, Tines 3B provides execution history, which teams use to investigate what went wrong. Autofix and Autotune are two Tines 3B features that propose repairs and improvements for review. Their output is a proposal, and the platform's Claude Marketplace listing says proposed changes are kept separate from production until they are reviewed and approved. The listing presents execution history, Autofix and Autotune together as the way to "keep software running reliably" on the Claude-powered platform.